Setting a token count for thinking is not possible on Claude Sonnet 5.6. A Messages API request carried over from a model such as Claude Sonnet 4.6 with `thinking: {"type": "enabled", "budget_tokens": N}` is rejected, and it has to be rewritten with adaptive thinking (the model chooses when and how much to think) and an effort level in place of the budget. The rejection is a 400 error that reads:

```text
"thinking.type.enabled" is not supported for this model. Use "thinking.type.adaptive" and "output_config.effort" to control thinking behavior.
```